**New to this. When a session detail changes, do I go back and correct where I first told Claude about it?**

Leave the original alone and add a message at the end. On Claude API models with preserved thinking, Claude Fable 5.2 for example, Claude's earlier reasoning stays valid only while everything sent before it is unchanged. Session facts such as the working directory or environment are announced a single time, either in the first user turn or in a `role: "system"` message appended after it. From then on you send only the delta, as a new appended message that says what changed:

```text
Primary working directory: /repo/worktrees/x (was /repo)
```

Editing the first announcement would lose the reasoning after that point or fail the request.